The credit card option on a sales-assisted Claude Enterprise invoice is one of two ways to pay; the other is bank transfer, by ACH or wire. Each invoice is emailed to the organization's billing contact with a secure payment link. Card payment has a ceiling: it is unavailable for any invoice of $50,000 or more, and the payment page does not display the card option at or above that amount. Those invoices must be paid by bank transfer.